**Eval rubric**

A rubric is the set of criteria that a judge model applies when grading a Claude app's output. It should consist of concrete, checkable claims, such as "the response cites at least one source from the context" or "the response does not fabricate API parameters". Vague scales like "rate helpfulness 1-5" are to be avoided. The rule is the same whether the rubric scores one output pointwise or is handed to a pairwise judge comparing two.